**Insight Health and Tennr compared: two uses of Claude Tag**

Anthropic's September 14, 2026 article profiled both companies as users of Claude Tag (beta), which brings Claude into Slack as a teammate. One used it chiefly for engineering operations, the other to maintain an internal tool.

| | Insight Health | Tennr |
|---|---|---|
| Business | MagicDocs, an AI referral coordinator for specialty medical practices | Patient orchestration platform automating intake, documentation, authorization, and scheduling |
| Start | Three months before the article | July 2026, with the launch of recruiting.tennr.com |
| Where | Engineering and support channels free of protected health information (PHI) | A dedicated Slack channel for the portal |
| Main job | Investigating production alerts, filing and de-duplicating tickets, reviewing PRs, carrying context between threads | Primary maintainer of an offer presentation portal built in Claude Code |
| Reported result | 97% of alerts in the critical alert channel closed without an engineer stepping in since go-live | Recruiters' natural-language requests returned as production changes within the hour |

MagicDocs reads faxes, referrals, prior-authorization requests, labs, and medical records, then writes structured data into the EHR for 1,100+ practices across 56 specialties. Insight Health also applied Claude Tag to hiring, vendor negotiation prep, contract reviews, and general business operations.

At Tennr, requests came from recruiters, People team members, hiring managers, and RevOps. That team taught Claude an emoji status legend and a ticket format covering ticket number, requester, commit link, screenshots, and a live test link.

The executives stressed different things. Insight Health CTO Saran Siva said that letting everyone see the reasoning of Claude Tag and its partner agent, Zeus, builds trust. Tennr's Abe Griffiths said, "Claude Tag is what makes internal tooling viable at all."